**Exercise: critique an eval case for a build-fixing agent**

A team uses the Claude API to run an agent that repairs broken builds over many turns of tool use. Their eval, a scored set of test cases, includes this one:

> `test_parse_date` fails in `utils/dates.py` with "ValueError: month must be in 1..12". Find the relevant changelog entry, explain the cause, and reply as JSON.

The agent answers in a single turn, and the grader gives 1 only if everything is right. Find three weaknesses.

**Answers**

1. *The prompt does the investigating.* It supplies the test name, the file and the log line, so a pass shows that the agent can read a hint, which is different from finding one. The rule for diagnose-or-fix cases is "symptom, not investigation": write what a user would plausibly report, such as "the nightly build broke after yesterday's merge", and leave the agent to fetch the rest.

2. *Three capabilities share one score.* Retrieval, reasoning and formatting are bundled, and a slip in any of them yields 0. A team that wants only a headline number can keep the case. A team that wants to know why one variant trails another should test one capability per case.

3. *The interaction shape is wrong.* The production agent works across many turns, and a single-turn case will miss effects that show up only in long multi-turn or agentic settings. The reverse mismatch matters too. Shape is one half of a realism check. The other half is distribution: set a handful of cases beside production traffic and see whether they look alike.